Cooking instructor Leila wants her site's recipes and menus to disappear once a live class begins, leaving only the meeting against a black background. Her developer looks for a simple way to do it.

Among its CSS fixes for Client View, one of the two web views of the Zoom Meeting SDK, the troubleshooting guide in the partner-built Zoom plugin (in Anthropic's `knowledge-work-plugins` repository) gives two rules for hiding your app when the meeting starts:

```css
body.meeting-active .your-app { display: none !important; }
body.meeting-active { background: #000 !important; }
```

Both rules apply only while the `body` element carries the class `meeting-active`. The first removes the element marked `.your-app`, which stands for the site's own interface, from display. The second sets the page background to black, `#000`. Leila's developer points the first selector at the element that wraps her recipes and menus.